**Q: Claude Code slash command that takes two inputs, an environment and a version. How?**

Use positional arguments. In the body of a Claude Code slash command, `$1` refers to the first argument, `$2` to the second, and so on, while the `argument-hint` frontmatter field names them in brackets. The `/deploy` example in the plugin-dev plugin's command-development skill (anthropics/claude-plugins-official) begins this way:

```markdown
---
description: Deploy to specified environment
argument-hint: [environment] [version]
allowed-tools: Bash(kubectl:*), Read
---

Deploy to $1 environment using version $2
```

It is invoked as:

```
> /deploy staging v1.2.3
```

Here `$1` is `staging` and `$2` is `v1.2.3`. The example reuses the placeholders further down, in lines such as "Verify $1 configuration exists" and "Check version $2 is valid".